**supplier-quote-request's output rules**

The supplier-quote-request skill in Claude for Manufacturing prints the documents it produces in full in the reply, with the bid comparison page as the one exception. An extra saved copy is allowed as Word or Excel but never as `.txt`, and a file cannot stand in for the reply. A record passed to another skill is saved and summarised instead of being pasted as raw YAML. The name on an approval is asked for and is never lifted from the account.